Giving Claude the ability to look things up online or read a page's content does not require writing a search client or a page fetcher. On the Claude API, Claude takes care of forming queries, fetching pages and processing results once the right tool definitions are in the request. The two server-side tools that provide this are web search (`web_search`) and web fetch (`web_fetch`).